**Secret redaction before a `tool_result` is sent**

Secret redaction is a filtering step that an application applies to output from the Claude API bash tool (`bash_20250124`). It takes the text a command produced and removes credentials and other secrets from it. Timing is part of the rule: the step happens before the output is placed in the `tool_result` block, the block that returns a command's output to Claude. Redaction is one of the controls added beyond isolating the bash session.